Two friends from graduate school compare notes. One has her own Max subscription and has started using Anthropic's research tools; the other works at a company on a Team plan and cannot find the same feature anywhere in Claude.

The product is Claude Science, which is in beta on the Pro, Max, Ultra, Team and Enterprise plans. Both friends are on eligible plans. The difference lies in who turns it on: Team and Enterprise users need their admin to enable Claude Science first. The friend on Max does not face that step, while the one on Team should ask her organization's admin to enable Claude Science before she can start using it.